**Do Opus 4.6, Opus 4.5 and Sonnet 4.6 follow the same computer use rules?**

*I'd love to treat these three as one case in my desktop-agent code. Same header, same clouds?*

They can share a branch. On Claude Opus 4.6, Claude Opus 4.5 and Claude Sonnet 4.6, the computer use tool (screenshots, mouse and keyboard) is in beta, uses the `computer_20251124` tool version and requires the `computer-use-2025-11-24` header on every request.

All three are listed on the Claude API, Claude Models on Google Cloud (Anthropic managed and Google managed), Microsoft Foundry (hosted on Anthropic), Amazon Bedrock (bedrock-runtime) and Claude Platform on AWS. None of them is listed on Amazon Bedrock or Microsoft Foundry (hosted on Azure). One difference lies outside computer use: Claude Opus 4.5 is deprecated on Anthropic-operated platforms, while partner-operated platforms set their own retirement schedules.